AutoBuilder is an AI system at etoro, the multi-asset social trading and investing platform. It takes a Jira ticket through to a shipped feature, according to Anthropic's etoro case study. The case study presents AutoBuilder alongside AutoFix, which resolves bugs in etoro's new mobile app, as part of how AI now sits at the center of the way fixes reach traders.